An IT automation specialist at a manufacturing company has a nightly script that finds a role in the Claude Enterprise organization by searching for the text "Project Editor". It works today, but a reviewer flags the match as fragile.

The reviewer is right. In the Claude API's List RBAC Roles response (`GET /v1/organizations/rbac_roles`, available to Claude Enterprise organizations only), `display_name` is the role's name. For a built-in role, meaning one that Anthropic provisions, it is Anthropic's name for the access that the role grants, and Anthropic may change that name. A script that matches on the text would then stop finding the role.

A lasting reference should store the role's `id` instead, a value such as `rbac_role_016J8xVtKpDq3Wy9ZmN2hR4s`. The specialist saves that `id` in his configuration and reads `display_name` from the current response only when showing a label.